An operations director is rolling out the overnight report at a second site. The export folder already holds several production days, and he would rather not wait for the trend chart to fill up from nothing.

The `morning-plant-pulse` skill in Claude for Manufacturing back-fills, but on the first run only. When the exports cover several production days, the run that creates the dashboard writes a record for every day that the planning, production and downtime exports fully cover. The trend therefore opens with history.

A day those exports cover only in part is still written, but with `data_complete: false`, so it shows as a gap and not as a bad day. After that first run there is no more back-filling: each later run writes the record for its own day.